`session_thread_id` is the value that distinguishes the threads of a workflow run in Claude Managed Agents (beta), where a run executes a program the agent wrote to run many agents. `agent_name` can't do that job, because several threads of one run can have the same name. Neither value, nor any other field or event, reveals the phase in which a thread works. Progress through a run is tracked with its phase events, `workflow_run.phase_started` and `workflow_run.phase_ended`.